After a power cut, a vending-machine operator's restocking service starts up and finds a note in its database: it began a supplier order that its Claude agent requested. The agent is still waiting to hear back.

Claude Managed Agents calls this client-run action a custom tool, and a call that is already in the client's stored record is never started again. Two replies are possible. If the output was stored, the client resends it. Otherwise it sends an error result saying that the outcome is unknown. In the C# SDK (under `client.Beta`), with `storedOutput` read from the service's own database:

```csharp
await client.Beta.Sessions.Events.Send(session.ID, new()
{
    Events =
    [
        new BetaManagedAgentsUserCustomToolResultEventParams
        {
            CustomToolUseID = call.ID,
            Content = [new BetaManagedAgentsTextBlock { Text = storedOutput ?? "The outcome of this call is unknown." }],
            IsError = storedOutput == null,
        },
    ],
});
```

The agent reads the result text, and the supplier receives no second order from the client.